A contractor named Tomás has a C++ bot that can already get into a Zoom call from a Linux machine. His client, a small events agency, now wants it to deal with recording, chat and the people attending, and he cannot see where those features live.

In the Zoom Meeting SDK for Linux, each feature has its own controller object, which the meeting service interface `IMeetingService` hands out. The Linux reference in the partner-built Zoom plugin (anthropics/knowledge-work-plugins) lists five getters:

| Method | Returns |
|---|---|
| `GetMeetingVideoController()` | `IMeetingVideoController*` |
| `GetMeetingAudioController()` | `IMeetingAudioController*` |
| `GetMeetingRecordingController()` | `IMeetingRecordingController*` |
| `GetMeetingParticipantsController()` | `IMeetingParticipantsController*` |
| `GetMeetingChatController()` | `IMeetingChatController*` |

For recording, Tomás fetches the controller from the service and then calls methods on it:

```cpp
IMeetingRecordingController* recordCtrl =
    m_pMeetingService->GetMeetingRecordingController();
SDKError canStart = recordCtrl->CanStartRawRecording();
```

The video, audio, participants and chat controllers come from their own getters on the same service.